**The `compaction` parameter**

`compaction`, with `type: "summarize"`, turns a call to the Claude API's beta `POST /v1/messages` into a compaction request. The conversation in `messages` is summarized, and the response holds only the resulting `compaction` block, with `stop_reason` `"compaction"`. Later requests send that block first in `messages`, in place of the messages it summarizes. The parameter cannot be combined with `context_management`.

```json
{
  "compaction": {"type": "summarize"}
}
```